`managed-agents-2026-04-01` is the beta header required for scheduled deployments, the Claude Managed Agents feature that lets an agent start sessions on a recurring cron schedule. The feature is in beta on every model. Three platforms offer it, each with beta status: the Claude API, Claude Platform on AWS, and Claude Models on Google Cloud (Anthropic managed).